Say one of your tools takes a long time to finish, and your design replies to Claude's call immediately with `status: "running"`. That design cannot run on the tool runner (beta) of the Claude SDKs, even though the runner is the default for most custom-tool agents. Your own code has to own the cycle of calling the API, handling tool use requests and returning results. The feature that forces this manual loop is called async tools.